Identifying governing standards is among the tasks Claude can take on in US legal research, as is researching federal law and state law. Both are listed capabilities of Midpage Legal Research, a plugin found in the Claude marketplace and intended for legal research and litigation work. The plugin requires a Midpage account.